`fail_on: never` in the Claude Security GitHub action means that no finding fails the pull request job, but some scan problems still do. The job fails even under `never` when the scan fails, runs outside auto mode, reports less than the job's `scan_effort`, or leaves no complete report (unless the pull request changes no files). An unverified report, or a scan that lost agents, fails the job under every `fail_on` value except `never`. A scan of a sparse checkout, or one that skipped a top-level folder, can still pass.